**I got a second `content_block_start` for a block I'd already begun. Server glitch?**

*After resuming a paused Claude stream, I expected only the remaining deltas. Resumable Messages beta.*

It's the designed behavior. The stream of a resuming request doesn't continue from the middle of a block. It opens the incomplete block again and sends it from its start. The output that the paused response already returned comes first, marked `"replayed": true`, and new output follows with `"replayed": false`:

```sse
event: content_block_start
data: {"type": "content_block_start", "index": 0, "content_block": {"type": "text", "text": ""}}

event: content_block_delta
data: {"type": "content_block_delta", "index": 0, "replayed": true, "delta": {"type": "text_delta", "text": "An ind"}}

event: content_block_delta
data: {"type": "content_block_delta", "index": 0, "replayed": false, "delta": {"type": "text_delta", "text": "ex speeds up"}}
```

Together, these two deltas give the text "An index speeds up".